The value of a Claude API ramp limit, which restricts how fast an organization's token usage on a model can grow, is the sum of two parts:

```text
ramp limit = highest per-minute usage of the model in the recent past + step
```

In any given minute, usage can go up to one step above that recent peak. As successful usage grows, the peak moves up and the ramp limit follows. It stops rising once it reaches the organization's rate limit.